**I'm resuming paused turns in my hand-written Go loop, and I'd hate for it to spin forever. What's a sensible guard?**

Count consecutive pauses and give up past a limit. `pause_turn` is the Claude Messages API stop reason for a server-side tool reaching its iteration limit, and you resume by re-sending the history. Anthropic's sample manual loop for the Go SDK allows 5 resumes in a row:

```go
pauses := 0 // declared before the for loop

// inside the loop, after appending resp.ToParam()
if resp.StopReason == anthropic.StopReasonPauseTurn {
    pauses++
    if pauses > 5 {
        log.Fatal("turn still paused after 5 resumes")
    }
    continue
}
pauses = 0
```

Any other stop reason resets the counter to 0, so the cap applies to an unbroken run of pauses rather than the total for the conversation.